Amara manages the budget for a twelve-person team that uses Claude Code through Amazon Bedrock. She has asked everyone to stick to two approved models and moderate effort, but the request lives only in a pinned chat message.

Managed settings make it policy. `availableModels` filters which models show up in the model picker, and the managed value replaces lower-precedence lists instead of merging with them. To constrain the auto-selected default model too, she adds `enforceAvailableModels`. For effort, `maxEffortLevel` caps the effort level for all models or per model, and it works on every provider.

Claude Enterprise plans also have organization admin settings for models and effort, but those don't reach sessions on Amazon Bedrock, Google Cloud's Agent Platform, Microsoft Foundry, or Claude Platform on AWS. Managed settings are therefore Amara's route.